**The `runner_pool_restricted` error in the Claude Tag API**

`runner_pool_restricted` accompanies a `400` from the Claude Tag API (beta, Claude Enterprise organizations only) when a request touches a restricted pool, a self-hosted runner pool that only some members may use. It's returned for putting a Slack channel or workspace on such a pool, and for changing or clearing the environment of one that's already on it. If the refused request also set the channel up, the `error_code` is `slack_channel_set_up_settings_refused` instead.